**Assigning a HubSpot record to someone: `hubspot_owner_id` takes the owner `id` rather than the `userId`, right?**

Right. The HubSpot plugin's API reference in anthropics/claude-tag-plugins says the owner `id`, not the `userId`, is the value written into `hubspot_owner_id`. Owners are the users who can own records, and the Owners API gives you two ways to find them:

```
GET /crm/v3/owners
GET /crm/v3/owners/{id}
```

The first call lists owners and accepts the parameters `email`, `limit`, `after` and `archived`. The second returns one owner, and its `idProperty` parameter is set to `id` (the default) or `userId`.